`model: haiku` is a line you set in a Claude Code subagent's definition to run that subagent, a helper Claude delegates work to, on Haiku:

```yaml
model: haiku
```

Use it when the work is simple, like collecting the files that import a module or checking links in the docs. Jobs of that kind don't need the bigger model, and Haiku costs a lot less per request. A second saving is to ask for short summaries back, so that twenty results don't fill your context anyway.